**Q: Got error 4735 on a Zoom token refresh. That's only the access token expiring, so I refresh again?**

No. According to the SaaS OAuth guide in the partner-built Zoom plugin in Anthropic's knowledge-work-plugins repository, error code 4735 during a refresh means the refresh token itself has expired. The app should prompt the user to re-authorize by redirecting them to the authorization route, which is `/connect-zoom` in the guide's example.

```javascript
try {
  await refreshToken(user.zoom_refresh_token);
} catch (error) {
  if (error.code === 4735) {
    // Refresh token expired - prompt re-authorization
    res.redirect('/connect-zoom');
  }
}
```

The guide refers to `oauth/troubleshooting/token-issues.md` for related problems.